**`autoModeEnabled` in Claude Desktop v2.9939.2**

`autoModeEnabled`, the Claude Desktop managed key that governs Auto mode, stopped defaulting to `false` in v2.9939.2 (2026-09-24). That release defined three states:

- Unset: the Code tab offers Auto mode, and new Code tab sessions start in it where the model supports it.
- `true`: the same, and Cowork offers it too. Cowork sessions still start by asking before each action unless the user last picked "Automatically approve".
- `false`: Auto mode is removed from both tabs.

Earlier releases treat an unset key as `false`, so Auto mode stays off on devices that have not updated.